# Call logging with Claude in Chrome: who does what

Claude in Chrome can turn a day of sales meetings into Salesforce records. The work is split between Claude and the salesperson. Claude reads the meetings in Google Calendar, finds the attendees of each one among the Salesforce contacts, and writes a draft activity log for every call. The salesperson adds notes about what was discussed and reviews every draft before Claude creates the records. Cross-referencing and formatting belong to Claude, and the context that makes a log useful comes from the person who took the call.

## How Claude reaches both systems

The mechanism is browser use: Claude works across the calendar and the CRM through the browser sessions that the user already has. Nobody has to configure an API, set up an integration or open an IT ticket to move call information from Google Calendar into Salesforce.

Relying on existing sessions brings one prerequisite. The user has to be logged into both Google Calendar and Salesforce in Chrome before starting. With those two sessions in place, Claude navigates between the sites to read meetings, look up contacts and create activity records.

## Where Claude pauses

Claude in Chrome asks for approval before it clicks a button such as "send," "publish," "post" or "submit," or any similar action button. The rule covers sending emails, posting to social media, submitting forms and messaging other people on the user's behalf. A salesperson can also request review in the prompt itself, by telling Claude to show all the drafts before it saves anything to Salesforce.